**`passthrough` user profile IDs on a message thread**

A `passthrough` user profile ID has to be consistent across a message thread, the Claude API beta (`message-threads-2026-08-12`) that stores a conversation between requests. Send the same ID on every request, or send it on none. A continue request that adds, changes or leaves out the ID compared with the create request returns a 404 with `thread_not_found`. When the mismatch was accidental, fix the ID and retry, because replaying the conversation in a new create request can lose earlier thinking blocks.